Reviewing a colleague's install notes for a laundromat chain's machine-status agent, Greta can't tell which certificate and key files belong in which Kubernetes namespace for the outbound proxy.

For the egress gateway (`cma-egress`) of self-hosted Claude Managed Agents, the `cma` namespace gets the certificate authority's certificate and key as a TLS secret. The `cma-server` namespace gets only the certificate, in a configmap. Both receive the same random gateway key:

```bash
kubectl -n cma create secret tls cma-egress-ca --cert=egress-ca.crt --key=egress-ca.key
kubectl -n cma-server create configmap cma-egress-ca --from-file=ca.crt=egress-ca.crt
GATEWAY_KEY=$(openssl rand -hex 32)
printf %s "$GATEWAY_KEY" | kubectl -n cma create secret generic cma-egress-gateway-key --from-file=gateway-key=/dev/stdin
printf %s "$GATEWAY_KEY" | kubectl -n cma-server create secret generic cma-egress-gateway-key --from-file=gateway-key=/dev/stdin
unset GATEWAY_KEY
```

The value is generated once and stored twice under `gateway-key`. Greta also adds a missing last step to the notes: delete the local `egress-ca.key`, since anyone with it can impersonate any website to the sandboxes.